Which parts of a Claude API federation rule survive when Microsoft Entra turns out to issue v1.0 tokens instead of v2.0? The matches on the managed identity's object ID, the token's subject and the tenant ID all carry over, since Entra writes identical values for them in both versions. A Workload Identity Federation setup still has to adjust its issuer, its `audience` and any `azp` match for v1.0, but it can leave alone whatever is keyed on `oid`, `sub` or `tid`.